**Organization verification activity types**

`verification_program_application_created` is a Claude Compliance API activity type meaning that an organization applied to a verification program. `verification_evidence_submitted` means that evidence was submitted for an organization's verification. `verification_portal_account_linked` records an account being linked to the organization in the Verification Portal, and `verification_portal_account_unlinked` records a previously linked account being unlinked from the organization. These values are accepted by `activity_types[]` on `GET /v1/compliance/activities`.

```
GET /v1/compliance/activities?activity_types[]=verification_evidence_submitted
```